**Q: A teammate's handoff notes for our Claude API auth list three IDs starting with `svac_`, `fdis_` and `fdrl_`. What am I looking at?**

Those are the three resources behind Workload Identity Federation, which lets workloads reach the Claude API with short-lived identity tokens. All three must be configured in the Claude Console before any workload can federate:

- `svac_...` is a service account, the non-human identity that the workload acts as.
- `fdis_...` is a federation issuer, which registers your OIDC identity provider with your Anthropic organization.
- `fdrl_...` is a federation rule, which binds the issuer to the service account.

Read together, they state that "tokens signed by issuer X, with claims that look like Y, may act as service account Z." X is the issuer, Z is the service account, and the rule holds the Y conditions.